Industry, time period and the metrics that deserve attention are examples of the background an analyst should hand to Claude along with a financial task. Someone asking for a peer benchmarking table might mention the target's sector, the years to compare and the operating metrics that matter most to the team. Sharing such details is the "provide context" practice recommended for Claude for Financial Services Skills, specialized tools that equip Claude for common financial analysis, research and document creation. These Skills remain in research preview and are offered exclusively to Claude for Financial Services users through a waitlist.